**Q: I'm new to this and just want something I can paste into a terminal. How do I check a spend limit increase request with curl, and where does my key go?**

This command calls the Claude API's beta Get Spend Limit Increase Request endpoint:

```bash
curl https://api.anthropic.com/v1/organizations/spend_limit_increase_requests/$SPEND_LIMIT_INCREASE_REQUEST_ID \
    -H 'anthropic-version: 2026-10-21' \
    -H "Authorization: Bearer $ANTHROPIC_API_KEY"
```

Set two shell variables first. `SPEND_LIMIT_INCREASE_REQUEST_ID` holds the ID of the request to retrieve, and `ANTHROPIC_API_KEY` holds your API key. The key travels as a Bearer token: the `Authorization` header contains the word `Bearer`, a space, and then the key. The `anthropic-version` header is optional, and this example sets it to `2026-10-21`.